An office manager at an architecture studio, Noor, keeps asking IT to set up, change or remove the sharing arrangements on partners' Zoom Phone accounts. The studio's developer decides to automate it and looks for the permissions involved.

The item in question is a user's shared access setting, and its scopes use the resource name `shared_setting`. The Zoom plugin in Anthropic's knowledge-work-plugins repository lists these granular OAuth scopes, the permission strings for each Zoom API endpoint, in `skills/oauth/references/granular-scopes.md`. Adding a user's shared access setting uses `phone:write:shared_setting`, updating it uses `phone:update:shared_setting`, and deleting it uses `phone:delete:shared_setting`. Each is available unsuffixed or with `:admin` or `:master`.

To cover all three of Noor's requests, the developer needs one scope per action. The unsuffixed set is:

```
phone:write:shared_setting
phone:update:shared_setting
phone:delete:shared_setting
```